Phase 4 (Install) of the `oncall-setup` skill in Anthropic's oncall-kit repository only works from the Slack channel. It opens with a connectivity checklist that a human carries out, not Claude. First, the human invites Claude to the on-call channel and to each alert channel to be watched:

```
/invite @Claude
```

Second, an Owner adds the repo to the channel's access bundle. The skill puts this verification before anything else in the phase.